**Restricting a Claude Managed Agents agent to trusted websites**

Web access for an agent does not have to mean the whole web. When a production deployment wants a research agent to draw only on sites it trusts, the Claude Managed Agents beta lets it name domains that are permitted and domains that are off limits. These allowed- and blocked-domain lists are part of the configuration for the toolset's web tools, `web_search` and `web_fetch`.